**Worked example: a grant proposal with Claude**

Suppose a researcher is writing a grant proposal on bilingual education. Anthropic's higher education page offers a sample prompt for this situation: "Review this grant proposal draft and suggest stronger evidence for the methodology section. I'm studying the effect of bilingual education on long-term literacy outcomes in immigrant communities." Several Anthropic products could serve different stages of the job.

The researcher begins with the evidence. Claude for Research Labs connects Claude to the databases and files that the research depends on. Anthropic says it helps spot gaps in the evidence, keeps context across a long conversation, and drafts sections grounded in the connected material.

Next comes the argument. Anthropic calls Claude "built for university rigor" and says that in tasks like synthesizing sources for a literature review it does not simplify complexity away. By that account the researcher should expect follow-up questions and pushback, along with help developing arguments that would not have been reached alone.

Revision happens in the document itself. Claude for Word works inside a Word file, where it can help structure arguments, tighten methodology sections, and give feedback on grant proposals or manuscripts. Its changes arrive as tracked revisions, and the researcher accepts, rejects, or adjusts each one.

Finally, there is the repeating work around the proposal. With Claude Cowork, a user sets up a recurring task once and Claude runs it on a schedule the user chooses. Anthropic's examples fit this case: reminders drafted from a grant calendar, a weekly digest of papers in the researcher's field, and summaries compiled from notes.